Language coverage in the `claude-api` skill is identical on both Anthropic surfaces that it documents. For the Messages API and for Claude Managed Agents (beta) alike, this open-source Agent Skill gives Claude reference material in eight languages: cURL, Ruby, PHP, Java, Go, C#, TypeScript, and Python. No language on the list is limited to a single surface.